The federation rule endpoints in the organization section of the Claude API share one authentication requirement. Creating, listing, getting, updating and archiving a federation rule, as well as adding, listing and removing a rule's workspaces, each require an OAuth access token with the `org:admin` scope. Admin API keys are not accepted on any of these eight endpoints, whose paths all begin with `/v1/organizations/federation_rules`.